Secret substitution for `environment_variable` vault credentials in Claude Managed Agents (beta) runs in one direction, outbound. The placeholder in a departing request becomes the real secret, but a token coming back is not masked. If a client trades the stored secret for a session token, as in an OAuth client-credentials grant, that token lands in the sandbox unredacted. For exchange-based flows like this, carry out the exchange yourself and put the resulting token in the vault instead.